Writing questions and golden answers is one of the two parts of an eval that can be time consuming and expensive; grading is the other. Golden answers are the references that model outputs are compared against. The Claude Cookbook recipe "Building evals" (March 3, 2024) notes that the writing can take considerable time when no dataset is already available and there is no way to create one other than by hand. It suggests considering Claude itself as a generator of the questions.